**I heard the Zoom plugin's Unreal skill has a short checklist for debugging. True?**

That's correct. The `zoom-meeting-sdk-unreal` skill, which belongs to the partner-built Zoom plugin in Anthropic's knowledge-work-plugins GitHub repository, links to a file named `RUNBOOK.md` under its "Operations" heading. The skill describes that file as a "5-minute preflight and debugging checklist," and it applies to Zoom Meeting SDK integrations in Unreal Engine projects. The runbook is listed apart from the skill's numbered "Start Here" reading order, which has its own troubleshooting file, `troubleshooting/common-issues.md`, as the ninth and last item.